A gap marker, in the grant-rfp-writer skill of Anthropic's Small Business plugin, is a note Claude inserts in a proposal draft when a number, reference, or credential is missing. Claude marks the gap and asks. The skill's sample reads:

```
[NEEDS RAY] Section 3, past performance ref #3 — need the contract value
and period for the Millbrook school district job. Says "approximately
USD 200k" in the 2024 proposal; the solicitation wants exact figures.
```

A good marker has three properties: it names who can answer, it says exactly what is needed, and it says why the placeholder is not good enough.